Some unfamiliar values in a frame are mapped to a fixed substitute. When the AI security server for a Claude Enterprise organization's Inference hooks meets a `reason` it has never seen, or a new `source.client`, it proceeds as if the value were `null`. Two objects are handled by their `type`. If that `type` is unknown on `sensitivity_labels`, the server reads the object as `not_checked`, and if it is unknown on `content`, the reading is `not_sent`.